# Design Note: Tracking Prompt Versions by Average Grader Score

**Context.** An application sends user questions to Claude through the Claude API using a prompt template. The team needs a way to choose between versions of that template.

**Metric.** Each version is run over an eval dataset, meaning a set of sample inputs, and a grader scores every response. The mean score across the dataset is the objective measurement for that version. With illustrative scores of 10, 4 and 9 on three questions, the mean is (10 + 4 + 9) ÷ 3 = 7.66.

**Procedure.** The first run establishes a baseline score. After that, the prompt is modified and the whole process runs again, from building prompts through grading, to reveal whether performance went up.

**Illustration.** Claude Academy's course on building with the Claude API gives this hypothetical comparison, which is not tied to a named Claude model:

| Version | Difference | Average |
|---|---|---|
| v1 | Baseline | 7.66 |
| v2 | Adds "Answer the question with ample detail" below `{question}` | 8.7 |

The v2 template in Python:

```python
prompt = f"""
Please answer the user's question:

{question}

Answer the question with ample detail
"""
```

The rise to 8.7 indicates that the additional instruction led to better responses in that example.

**Policy.** Measured performance drives three practices:

1. Versions are compared by their numbers.
2. The version with the best score is the one put to use, which is v2 in the table above.
3. Iteration continues, with further revisions evaluated the same way to look for an even better approach.